A connector URL, for an MCP server on an MCP tunnel in Claude Enterprise, joins two parts: the server's tunnel hostname and its path. A server at the hostname `https://docs.abc123.tunnel.anthropic.com` with the path `/mcp` has the connector URL `https://docs.abc123.tunnel.anthropic.com/mcp`. When you set up **Tunnel OAuth configuration**, the connector setting that holds OAuth URLs, give this URL to an Owner. The same handover includes the collected OAuth values, the authentication settings to choose, and the OAuth client ID if there is one.